Sofia is building a helper that answers questions using only Canadian government pages and one standards body's site. She has copied full addresses out of her browser, prefix and all, and is now wondering whether she must also list every sub-site separately.

The setting she is filling in is `allowed_domains`, a field in the Messages API web search tool's entry that limits search results to named sites. It takes a list, and each item is written as a bare domain with no `https://`:

```json
{
  "type": "web_search_20260209",
  "name": "web_search",
  "allowed_domains": ["canada.ca", "csagroup.org"]
}
```

So she writes `canada.ca`, not `https://canada.ca`. There is also no need to enumerate sub-sites, because a domain's subdomains are included: listing `canada.ca` covers the subdomains beneath it, and the same goes for `csagroup.org`.